A researcher marks one changed file to discuss with Claude, steps away, and returns to find that a scheduled prompt ran meanwhile. She wonders whether her selection was used up. In Claude Code's diff mod, the `/diff` plugin, a file's ask button arms that file so its hunks ride the next prompt once. A task's notice, a scheduled prompt or a peer's message leaves it armed. When she submits her own prompt, the `prompt.submit` hook checks the armed file again, adds its hunks to the prompt's context and disarms it.

A separate hook, `turn.complete`, matters where the pane reads a version-control system other than git. At the end of a main-loop turn with the pane seen, it has the next poll ask that system's `revision` anew.